**Payments that repeat**

Anyone hoping to hand a repeating charge over to Claude Duet should know that it can't currently set one up through Stripe's wallet. What it can do is pay for individual purchases that the user approves, each on its own one-time card. Recurring payments are outside what Claude Duet supports with Link. The wallet is offered in the Claude Duet research preview to US Pro and Max users who have a US payment method.